A request about Polish or EU law is sometimes broad, or it touches several legal fields at the same time. In Lawtern, a legal plugin in the Claude marketplace, one skill is the starting point for such cases: it recognises what the task is, works out the missing facts and directs the work to the right Lawtern skill. That skill is named asystent. The plugin's listing cautions that answers are not legal advice.